**I've enabled Remote Control and Members' computers for Claude Science, but people still can't run code directly on their laptops. What did I miss?**

Check a setting that lives on the Claude Code admin page. On Team and Enterprise plans, letting members run Claude Science code directly on a Mac, Windows PC, or Linux computer also requires an Owner to leave **Desktop** on in **Organization settings > Claude Code**. That's in addition to **Remote Control** and **Members' computers** in **Organization settings > Claude Science**.

If **Desktop** is already on, your organization may not be eligible. Running code directly isn't available to some organizations, HIPAA organizations among them. Where it is available, it gives members' files less protection.